**Q: How do I replace the EFS encryption key on Google Cloud? Is it a whole different procedure from replacing a bucket?**

It's shorter, and the saving step works the same way. A platform offering Enterprise Frontier Safeguards (EFS, in beta) on Claude Models on Google Cloud (Google managed) creates another key and then saves it as it would save a replacement bucket: sign in as an admin and save it.

Leave the old key working until it expires, because Anthropic needs it for data already stored. Key availability also affects live traffic. All end customers in your project share its key for each region, and if that key becomes unavailable, their requests to any Claude model can be refused within about an hour, until it works again.